The Report Analysis Playbook is a reference file, stored at `references/analysis-playbook.md`, inside the tres-report-analyzer skill of the TRES Finance plugin for Claude Code. That skill analyzes TRES report XLSX exports. The playbook holds a detailed analysis checklist for each TRES Finance report type, and its instruction to Claude is simple: once the type of report has been identified, follow the checklist written for that type.